Two jobs on claude.ai content call for two different permissions in Anthropic's Compliance API. An export job that pulls chats, files, and projects needs read access, while a cleanup job that removes them needs delete access. Both use a Compliance Access Key, which primary owners and organization owners create in claude.ai. The export job's scope is `read:compliance_user_data`, and the cleanup job's scope is `delete:compliance_user_data`.